Skiers ask a resort's chat assistant which lifts to head for. A good answer needs public snow reports, the resort's own lift-status feed and, for complicated multi-day plans, input from a more capable model. The developer assumed each would need its own request.

On the Messages API, a single request can offer all three. Web search (`web_search_20250305`) is a server-side tool, the lift feed is a client-side custom tool, and the stronger model is reached through the advisor tool (`advisor_20260301`, in beta with the header `advisor-tool-2026-03-01`). All of them are listed in the same `tools` array.

The executor, meaning the model doing the main work, can search the web, call the advisor and use the lift-status tool within one turn. The plan that the advisor returns can shape which tool the executor picks next.